**What does the demand-received skill in the claude-for-legal litigation plugin actually do?**

The demand-received skill belongs to litigation-legal, the Litigation Counsel plugin in Anthropic's claude-for-legal GitHub repository, and it triages a demand letter that the company has received. The skill has Claude extract the letter's fields, cross-check them against the company's portfolio of matters, assess the merit of the demand, and present response options along with a recommendation. If escalation is warranted, the skill hands off to one of two other skills in the plugin, `matter-intake` or `demand-intake`. Like every output of the plugin, the triage is a draft for attorney review and not a legal conclusion.